**Scope for fetching a Zoom Phone AI call summary?**

The endpoint is Get User AI Call Summary Detail, and it has its own scope name, `ai_call_summary`, rather than the `call_log` name used by many neighboring endpoints. The Zoom plugin's granular scopes reference (the plugin is partner-built and lives in the anthropics/knowledge-work-plugins repository) places it in the Zoom Phone Call Logs table and lists three OAuth scopes for it:

- `phone:read:ai_call_summary`
- `phone:read:ai_call_summary:admin`
- `phone:read:ai_call_summary:master`

An unsuffixed version is among them, alongside the versions that end in `:admin` and `:master`.